**What a request needs to pace a whole job**

A city-council meeting digest tool wants Claude Sonnet 5.6 to know how many tokens it has for an entire multi-step job. The developer asks which API to call and what to switch on.

The feature is task budgets, an advisory token total for an agentic loop. It is in beta and has three requirements: the Messages API, a supported model (Claude Sonnet 5.6 is one), and the `task-budgets-2026-03-13` beta header. The Python SDK passes that header through `betas` on the beta client:

```python
client = anthropic.Anthropic()

with client.beta.messages.stream(
    model="claude-sonnet-5-6",
    max_tokens=64000,
    output_config={"task_budget": {"type": "tokens", "total": 80000}},
    messages=[{"role": "user", "content": "Digest this month's meetings."}],
    betas=["task-budgets-2026-03-13"],
) as stream:
    response = stream.get_final_message()
```

The list of supported models varies by platform.